Before adding a new tool, the manager of a stationery shop on Horoshop (Хорошоп) wants to see which separate jobs it is built for, so she can match them to her weekly chores.

Store Manager for Horoshop by MakeBox, a plugin in the Claude marketplace, lists its skills, which are named parts that each handle one kind of task. They include:

- check-catalog, which audits the catalog without changing it
- check-payments, which compares payments with unpaid orders
- connect-horoshop, which checks that the plugin is active and the store is connected
- control-stock, which finds products running out, sold out or not selling
- import-price-list, which compares a supplier price list with the catalog
- manage-catalog, which finds and edits products and categories

According to the listing, the seller approves every change.